**Google Cloud Storage: moving to a new EFS bucket**

Google Cloud Storage is one of the bucket types for customer-owned storage in Enterprise Frontier Safeguards (EFS), a beta feature of Claude Platform. If your workspaces use a Google Cloud Storage bucket and you want to move to a new one, talk to your Anthropic account team before you make the move. The reason is that Anthropic limits the number of buckets.